A preserved-thinking measurement on the Claude API shows whether replayed thinking blocks still match the conversation that produced them. Its meaning depends on how much thinking the traffic holds. If production traffic genuinely carries little thinking, a clean result indicates low exposure to the check. It does not mean the harness, the code that builds requests, has passed. The report should state the low exposure as the finding.